**Does `fallbacks: "default"` guarantee a fallback after a refusal when I'm using async tools?**

No. In a Claude Messages API request that has the wait tool, a running result (for a call in progress), or a late result (sent later for such a call), `fallbacks: "default"` makes the API skip any fallback model that doesn't support async tools. If skipping leaves no fallback model for the refusal's category, the refusal stands, so your code still needs to handle refusals.

This differs from listing models yourself. With an explicit list in `fallbacks`, a model that lacks async tool support isn't skipped, and the request returns a 400 error instead.